Kwame runs a museum's online tours and wants a Windows program to play its own narration and prepared footage into a video session, in place of a person's real microphone and webcam.

Feeding media in this way is called injection, and the Zoom Video SDK for Windows provides virtual device classes for it. The partner-built Zoom plugin's Windows reference (anthropics/knowledge-work-plugins) lists six. Three are for injection: `IZoomVideoSDKVirtualAudioMic` is a virtual audio microphone, `IZoomVideoSDKVideoSource` is a video source, and `IZoomVideoSDKShareSource` is a share source. `IZoomVideoSDKVirtualAudioSpeaker` is a virtual audio speaker. The last two handle preprocessing: `IZoomVideoSDKVideoSourcePreProcessor` for video and `IZoomVideoSDKSharePreprocessor` for share.

Kwame's narration maps to `IZoomVideoSDKVirtualAudioMic` and his footage to `IZoomVideoSDKVideoSource`. If he later wants the footage to appear as shared content, the class to look at is `IZoomVideoSDKShareSource`.